**Decision guide: what to put in `content` for a browser member result**

The `content` of a `tool_result` for the Claude API's browser use tool (`browser_toolset_20260801`) depends on which member tool ran and how the call ended. Three block types are available: `text`, `image` and `browser_state`, the last of which describes tabs and state changes. Any other type leads to `invalid_request_error`.

**Did the executor refuse the call?** Send text only, with `is_error: true`. A navigation blocked for its URL scheme can read `Error: Navigation refused. Only http and https URLs are allowed.` A disabled or unimplemented member can read `Error: javascript_exec is not enabled in this environment.`

**Was it a successful `new_tab`, `switch_tab`, `close_tab` or `list_tabs`?** Send one `browser_state` block alone. The API builds what Claude sees from the block, so adding a text confirmation next to it invalidates the request. For `new_tab`, the block also needs exactly one `tab_opened` that points at the active tab:

```json
[
  {
    "type": "browser_state",
    "tabs": [
      { "tab_id": "tab-1", "title": "Documentation", "url": "https://example.com/docs" },
      { "tab_id": "tab-2", "title": "Pricing", "url": "https://example.com/pricing", "active": true }
    ],
    "state_changes": [{ "type": "tab_opened", "tab_id": "tab-2" }]
  }
]
```

**Does the result include a picture?** Resize it first, because toolset images aren't downscaled by the API. An `image` is rejected when it exceeds the model's image size limits. It is also rejected when it exceeds the tighter per-image limit for requests with more than 20 images, where earlier screenshots and `zoom` images count toward the total.

**Was it any other successful call?** Return the member's text or image. The `browser_state` block is optional here and is worth adding when tabs changed or there are state changes to report.